**Briefing: publishing skills and plugins to an organization's library in Claude**

*What was announced.* In an entry in the claude.com changelog titled "Publish skills and plugins to your organization's library," Anthropic said that members of an organization can publish a skill or plugin they built themselves to that organization's library in Claude. The entry was filed under the IT and admins department and covered two account types, Team and Enterprise.

*Availability.* The two plans had different dates. Publishing to the library was generally available on the Team plan at the time of the announcement. The Enterprise plan was set to receive it on September 18.

*What the library does.* The library is the shared place where an organization's published skills and plugins are kept. Once a member's skill or plugin is published there, everyone in the organization can find it and use it. The member does not need git to publish.

*Who controls it.* Members do the publishing, but the organization's owners decide how it works. In admin settings on claude.ai, owners pick one of three values for publishing: Open, Requires review, or Off.

*The starting value.* On the Team plan, publishing is Open by default. A Team organization whose owners want Requires review or Off has to select that value in admin settings on claude.ai.